A facilities manager at a school district must compare three boiler replacement bids that differ in cost, schedule and warranty. He does not want an AI model to jump to a recommendation without working through the trade-offs. Anthropic's article "Best practices for prompt engineering for 2026" describes a technique for such tasks, chain of thought (CoT) prompting, which involves requesting step-by-step reasoning before the answer. The article says it helps with complex analytical tasks that benefit from structured thinking.

The basic form is to add "Think step-by-step" to the instructions. The manager can paste in the bids, ask for a recommendation, and request step-by-step reasoning first. The article adds that Claude's extended thinking feature, which automates structured reasoning, is generally preferable when available, and that manual CoT remains valuable when that feature isn't available or when someone needs transparent reasoning to review.